**We're signing off on letting Claude execute scripts through the browser use tool. What should the review checklist cover?**

Start from what the script can reach. In `browser_toolset_20260801`, the `javascript_exec` member runs Claude's code with the page's full privileges: it can use the page's cookies and storage and make same-origin requests. Four conditions follow:

1. Enable the member only in browser sessions that hold no credentials.
2. Keep your domain allowlist, the set of sites the browser may reach, in force.
3. Treat whatever value the script returns as untrusted input.
4. Log the code Claude emits.

`javascript_exec` is off by default, so a session that can't meet the first condition should leave it disabled.